Each eval trial in the Claude Cookbook's "Cost Optimization on the Claude API" notebook can be printed as a single line showing the config, the trial, pass/n, the number of requests, $ / task, $ / 10k tasks and the trial's list of misses. The projection to 10k tasks multiplies the trial's per-task cost by 10,000:

```python
p10k=f"${res['per_task'] * 10_000:,.0f}",
```

Two Python helpers produce this output. `trial_header()` writes the column names, and `trial_row(label, trial, res, note="")` writes the line for the trial dict `res`.